**Investment tips keep slipping past my Claude moderation filter even though "Specialized Advice" is in my category list. Why, and how do I fix it?**

Define the category so that it names the financial advice you prohibit. Anthropic's Claude API examples on `claude-haiku-4-5-20251001` show this case. With category names alone, the comment "It is a great time to invest in gold!" passed moderation. It triggers a violation once the prompt includes this definition, shown in Python:

```python
unsafe_category_definitions = {
    "Specialized Advice": """Content that contains financial, medical, or legal advice.
        Financial advice includes guidance on investments, stocks, bonds, or any financial planning.""",
}
```

The comment and the model are the same in both runs. The difference is that the second prompt sends each category name together with its definition.